**Our Claude Desktop on 3P export reaches the collector. Can we keep the logs as files, and is there a way to check content capture on one machine?**

Both are possible. When you export telemetry from Claude Desktop on third-party (3P) to your organization's own OpenTelemetry collector, you can store the logs in files. You can also check content capture on a device.

Content capture is the part of the export that includes content. That content is exported only to your configured `otlpEndpoint`, and Anthropic does not receive it. File storage and the device check both relate to your own export of session activity, which is independent of the crash reports and product analytics that the app sends to Anthropic by default.